**An experimental setting that the app ignores**

Kwame likes trying early features. He turned on an experimental option in his Claude Code settings, started a new session in the Code tab of Claude Desktop, and saw no sign of it. Because Desktop and the terminal share settings files in local sessions, he suspects a typo and rechecks his configuration.

The option is Code Mode, an experimental Claude Code feature, and a typo isn't needed to explain what he sees. Desktop sessions start without Code Mode even when it is turned on in settings, so editing the settings again won't bring it into the Code tab.

To use Code Mode, Kwame runs the Claude Code CLI in a terminal. He doesn't have to give up the app, since the CLI and Desktop can run at once on the same machine and project.